**Q: The README for Anthropic's Email Agent demo (in claude-agent-sdk-demos) shows both `bun install` and `npm install`. So I assume Claude is free to pick either tool when it works on that project, right?**

No. The README does list npm as an alternative for someone setting up the demo, with Bun or Node.js 18+ as the runtime prerequisite:

```bash
bun install
# or npm install
```

The instruction for Claude is stricter. The demo's `CLAUDE.md`, the project file that gives Claude its directions, says:

```
- always use bun in this project
```

Under that rule, Claude is told to use the Bun runtime throughout the `email-agent` project, which means commands such as `bun install` and `bun run dev` rather than `npm install` and `npm run dev`.